The web domain restrictions feature on Claude Platform applies to two tools, `web_search` and `web_fetch`, and determines which hosts each one may contact. It works through two lists: `allowed_domains` names the only hosts a tool can reach, and `blocked_domains` names hosts it can never reach. Two APIs support the feature, at different stages of release. In the Messages API its status is Available. In Claude Managed Agents its status is Beta, and requests there need the `managed-agents-2026-04-01` beta header.